# How to gate unsandboxed Bash requests with `canUseTool` (TypeScript Agent SDK)

With `allowUnsandboxedCommands` enabled in the `sandbox` option of `query()`, the model can ask to run a command outside the sandbox. It makes the request by setting `dangerouslyDisableSandbox: true` in the tool input, and Claude Code then evaluates permissions for it. A command that runs this way has full system access, so your `canUseTool` handler, the function that allows or denies tool calls, must validate these requests carefully.

1. Enable the sandbox and unsandboxed requests, and set `permissionMode: "default"`.
2. Write your own check for commands, here named `isCommandAuthorized`.
3. In the handler, detect Bash calls that carry the flag, and deny any that fail the check.

```typescript
import { query } from "@anthropic-ai/claude-agent-sdk";

for await (const message of query({
  prompt: "Deploy my application",
  options: {
    sandbox: { enabled: true, allowUnsandboxedCommands: true },
    permissionMode: "default",
    canUseTool: async (tool, input) => {
      if (tool === "Bash" && input.dangerouslyDisableSandbox) {
        if (isCommandAuthorized(input.command)) {
          return { behavior: "allow" as const, updatedInput: input };
        }
        return {
          behavior: "deny" as const,
          message: "Command not authorized for unsandboxed execution"
        };
      }
      return { behavior: "allow" as const, updatedInput: input };
    }
  }
})) {
  if ("result" in message) console.log(message.result);
}
```

4. Review your allow rules. This gate judges only the requests that reach the handler, and some unsandboxed requests never do. If an allow rule like `Bash(curl *)` approves the command, Claude Code skips `canUseTool`, and `isCommandAuthorized` is not called for that request.